`effortLevel` is a Claude Code setting from which a background session can inherit its effort. In v2.1.203, an effort inherited this way began following later edits to the setting. Before that version, the value was fixed at dispatch, the moment the session was started. Background sessions are dispatched and monitored in agent view, which is in research preview.